Ferry service notices sit in a database column as ordinary strings. The developer of a passenger help bot wants Claude's answers to point back to those notices and wonders whether each one must first become a PDF.

No conversion is needed, because the Claude API's citations feature accepts plain text documents. The `source` object of the `document` block takes three fields: `"type": "text"`, `"media_type": "text/plain"` and the text itself in `"data"`. In Python, the content block for a Messages API request looks like this:

```python
notice = {
    "type": "document",
    "source": {
        "type": "text",
        "media_type": "text/plain",
        "data": "Bicycles board first. Dogs must stay on the outer deck.",
    },
    "citations": {"enabled": True},
}
```

The outer `type` is `document`, while the inner one describes the source as `text`. The API chunks the notice into sentences, and citations to it give a 0-indexed character index range.